**I write technical material with tables and formulas, and I'm looking at Pagespool's Markdown to Word plugin for Claude. My assumption is that the output is basically plain text dropped into a .docx, so I'd have to rebuild the structure myself. Is that how it goes?**

No. According to its marketplace listing, the Markdown to Word plugin returns a .docx file with real headings, tables, footnotes and equations, and you can go on editing all of them in Word. Your tables and formulas are among the four kinds of element it names. The listing's own phrase is "real headings, tables, footnotes and equations that you can go on editing in Word," so the converted file is meant as a working document you continue with.